**Q: Funny thing in a memory handler I inherited: the "doesn't exist" text for viewing lacks the "Error:" that the others have. Typo?**

That matches the recommended wording for the Claude API memory tool (`memory_20250818`), where the missing-path message changes by command:

- `view`: `"The path {path} does not exist. Please provide a valid path."`
- `str_replace`: `"Error: The path {path} does not exist. Please provide a valid path."`
- `insert` and `delete`: `"Error: The path {path} does not exist"`
- `rename`: `"Error: The path {old_path} does not exist"`

Only `view` goes without the prefix, and only `view` and `str_replace` ask for a valid path. These strings are recommendations. Claude reads whatever text your tool result holds, so your application can return different wording if it needs to.